**Q: Any control over how Claude's thinking gets displayed? And do all models write progress updates?**

There is control: thinking on Claude Platform has display options. These options come with their own beta headers and their own streaming behavior, so when you pick one, look up both the header it calls for and how it behaves in a streamed response before you build a user interface around it. Progress updates are a per-model matter. Certain Claude models write them, so check that yours is among them before your app depends on them. Anthropic's thinking documentation for the Claude API lists the display options, their beta headers, their streaming behavior and the models that write progress updates.